A site reliability engineer keeps a log search for Claude Code policy problems in scripted `-p` (non-interactive) runs. It matches `Managed settings failed to load; policies from the failed source are NOT in effect:`. After an upgrade, broken hook entries no longer show up in it.

The header changed. Before v2.1.300, a `-p` run listed this case under that older text. From v2.1.300, a hook entry that can't load from managed settings, the organization's deployed policies, appears on stderr like this:

```text
Managed settings contain invalid entries, including PreToolUse/PermissionRequest hooks that are NOT loaded; fix or remove each entry:
  <source> (<field>): <message>
```

Every line gives the source, then the field when there is one, then the problem. Examples are an unknown hook `type` or a hook declared outside the `hooks` key. He adds the new header to his search.